**Question:** I've hand-written the same tool-calling loop for Claude three times now, plus input checks for each tool. Do the official SDKs help with any of this?

**Answer:** They do, through tool helpers, which launched in beta on September 17, 2025, for the Python and TypeScript SDKs. Tool helpers simplify both creating tools and executing them, and they include two parts that match your repeated work:

- **Type-safe input validation** addresses the checks that you write for each tool's inputs.
- **A tool runner** automates tool handling in conversations, the job that your loop does now.

That launch covered Python and TypeScript. Usage details are in the `anthropics/anthropic-sdk-python` and `anthropics/anthropic-sdk-typescript` repositories on GitHub.